**I've set up my Zoom credentials for an iOS Video SDK build, but how does the app know which session it's in and what name to show for the person? Are those settings I look up somewhere?**

They are runtime values that your application supplies. The partner-built Zoom plugin in Anthropic's knowledge-work-plugins repository covers both in its Video SDK iOS reference. `VIDEO_SDK_SESSION_NAME` holds the session/topic identifier, and it is generated by the application workflow. `VIDEO_SDK_USER_NAME` holds the session display name, and it is derived from the app identity or profile. The reference labels each of them "Runtime" in its Required column, in contrast to the key, secret and token endpoint, which are marked as required.